**Q: My AWS KMS key policy for Claude has two UUID conditions, and verification fails. Which value goes in which? I suspect I mixed something up.**

They hold different IDs, and a mistake in either one fails the check for customer-managed encryption keys (CMEK) on AWS KMS.

The `org_uuid` condition identifies your organization. It must list your Anthropic organization ID as the plain UUID, with the `org_` prefix left off.

A `compartment_uuid` condition identifies workspaces. If your policy has one, it must list the compartment ID of each workspace the key is attached to, so a key attached to three workspaces needs all three compartment IDs there.

Compare both conditions against those rules, correct the policy, and then run the check again, for example with **Verify** in the Claude Console.